**Providers beyond Amazon Bedrock stop SSH resume**

Claude Desktop's resume refuses a Linux or macOS SSH host over providers in two ways, each logged as the last word of the device's `main.log` line on whether conversations on the host may be resumed. When the host's managed settings have an `allowedProviders` list with entries besides `bedrock` and `mantle`, the word is `wider_list_in_force`. When Claude Code on the host, run through its launcher if one exists, names something other than Amazon Bedrock as provider, the word is `other_provider`.